A .NET application may need a part of the Claude API that is undocumented, or one that its client library does not yet support. Working with both kinds of functionality is supported in the Anthropic C# SDK. The SDK's types exist to make the documented API convenient to call, and support for undocumented API functionality is offered in addition to them.